A triage workflow for security findings, usable with one's team the very next day, is the stated outcome of the final, hands-on stage of an Anthropic session held with Tenex. Before that stage, participants hear the big picture and then watch Claude Security demonstrated live. Someone who has never used Claude and has never written code can follow it, because it is pitched as a 101. The session is "Claude for Security Leaders: Cyber 101 Virtual Workshop with Tenex."